A travel booking service keeps the pending connection from Claude in a single session field. A tester starts adding the connector in two tabs, and the second attempt overwrites the first.

For signing in with Claude (beta), the connector's authorization server handles Claude's request, the authorization request that asks for access to the person's account, in a way that keeps attempts apart. First it validates the request like any other authorization request. Then it generates a new random value and saves the request under that value in the browser session, together with the current time.

The server carries the random value in its pages, so each tab points to its own saved request and two open tabs don't mix. The saved time is used later, because Claude's request lasts 30 minutes.